Sometimes an application wants an AI model to see a piece of data, such as the contents of a document, without making the model call a tool to retrieve it. Putting that data straight into the prompt is the more efficient route to supplying context. The Model Context Protocol (MCP) supports this through resources: the MCP server exposes the information as a resource, and that information can then be included in prompts directly instead of being reached through tool calls.